**We run an internal LLM proxy that accepts ordinary Claude API requests with one static key. I assume self-hosted Claude Managed Agents needs `inference.provider: gateway` for that?**

It doesn't. A model gateway that takes the same requests as the Claude API and uses one long-lived credential works with the default `anthropic` provider, so keep that. Point `ANTHROPIC_BASE_URL` at the gateway's address, and put the credential that the gateway expects in either `ANTHROPIC_API_KEY` or `ANTHROPIC_AUTH_TOKEN`.

The `gateway` provider is for other cases: short-lived tokens, a credential in another header, the gateway's own model IDs, Amazon Bedrock's InvokeModel format, or the `rawPredict` format of Claude Models on Google Cloud (Google managed).